Four kinds of HR question each have their own skill in one Claude marketplace plugin. Directory and org chart lookups go to `ukg-directory-skill` (UKG Directory). Leave balances and requests belong to `time-off-skill` (Time Off & Accruals). Earnings, deductions and taxes fall to `employee-pay-statement-skill` (Employee Pay Statement), while policy questions are handled by `search-documents-skill` (Search Documents). The plugin that bundles these four skills is UKG Anywhere for Claude.